A CDN, web application firewall (WAF), bot-management rule, or rate limiter placed in front of an MCP server can block Claude's connector request. The block happens before the application sees the request, and it can occur even when the hostname resolves correctly. To check, search the edge or CDN logs for `403` or `429` responses that the application didn't generate, paying particular attention to the time of a Connect attempt. This is one cause of "Couldn't reach the MCP server."